**Q: How do I tell the Anthropic Terraform provider which cloud to manage?**

A: Set the `platform` argument in the `provider "anthropic"` block. It selects where the provider manages resources, and it accepts four values:

- `anthropic`, which is the default when you leave the argument out
- `aws`, for Claude Platform on AWS
- `google_cloud`, for Claude Models on Google Cloud (Anthropic managed)
- `bedrock`, for Amazon Bedrock

The values `aws` and `bedrock` select different platforms, even though both require `aws_region` and `aws_account_id`. A block for Google Cloud looks like this:

```terraform
provider "anthropic" {
  platform             = "google_cloud"
  google_cloud_project = "my-project"
  workspace_id         = "wrkspc_01..."
}
```